**Q: So an individual employee's pay should only turn up in the payroll and tax outputs of Anthropic's small-business plugin, not in a general business brief?**

Correct. The plugin's shared personal-data file, `small-business/shared/personal-data.md` in anthropics/knowledge-work-plugins, limits per-person pay, meaning rate, hours, gross, net and deductions, to payroll and tax outputs. It names them: the skills `payroll-prep`, `plan-payroll` and `tax-season-organizer`, and the journal lines in `month-end-prep`. For `month-end-prep`, the allowance is specifically those journal lines. The file says per-person pay never appears in a brief, a pulse, a hiring output or a customer-facing draft, so one employee's rate or net pay stays out of those deliverables.